**Q: If I push a policy that blocks a connector tool, everyone has to restart Claude Desktop before it applies, right?**

Not since v5.11492.0 (2026-11-12), in third-party deployments, where Claude Desktop uses your organization's own model provider. That release made a connector tool set to `blocked` through device management take effect without a restart. Open sessions refuse the tool at the app's next configuration check, which happens every 10 minutes by default, so the block waits for that check instead of applying the moment you push it.

The change covers connectors that the app itself connects to.